A podcast production tool, written in Go, hands episode transcripts to a Claude Managed Agents session (one run of an agent that already exists) to produce show notes. The first version fetched the session's event history on a timer, so editors saw progress in jerky batches.

A live feed suits this better. The Anthropic Go SDK streams a session's events over SSE (server-sent events) through `StreamEvents`, which sits in the `client.Beta` namespace. It takes the context, the session ID and a params struct, which can be empty. Defer `Close` on the next line so the stream is released when the function returns.

```go
stream := client.Beta.Sessions.Events.StreamEvents(ctx, session.ID, anthropic.BetaSessionEventStreamParams{})
defer stream.Close()
```

Only events that happen after the stream opens are delivered, so make this call before sending the transcript as a user message.